A railway modeling shop has an agent that clicks tiny track junctions in layout-design software. The monitor is large, so screenshots get shrunk a lot, and the developer is comparing three models on the `computer_20251124` computer use tool, which is in beta and needs the `computer-use-2025-11-24` header.

On that tool, Claude Sonnet 4.6 is more mechanically precise at clicking than Claude Opus 4.6, and it is more robust when screenshots require heavy downscaling. Between those two, Claude Sonnet 4.6 suits this job better.

Claude Opus 4.7 narrows the gap. Its click precision is roughly comparable to that of Claude Sonnet 4.6, and its higher resolution limit means less downscaling. It accepts up to 2,576 pixels on the long edge, where earlier models accept up to 1,568. All three models support computer use only through `computer_20251124`.